**A test that expects the cutoff to be instant**

An integration test for a board game rules assistant unlinks a publisher and immediately asserts that the next Claude API call billed to that publisher fails. The test passes on some runs and fails on others. The assistant uses Linked billing from Claude Platform OAuth, which is in beta.

The assertion is stricter than the platform's behavior. After an unlink, new requests that bill the customer typically stop within about 10 seconds. That timing is the same no matter who did the unlinking, the developer or the customer. A request that was already running when the link ended is allowed to finish, and it is billed to the customer.

The test should allow for that window before expecting a refusal, and it should treat about 10 seconds as typical behavior. It also shouldn't expect in-flight requests to be cancelled or to go unbilled.